**We've been comparing tools for internal decks and dashboards. What did Pendo find with Claude Code, and does the stuff people make there actually get reused?**

Pendo's finding, as reported by Chief AI Officer Zain Lakhani in Anthropic's customer Q&A, was that Claude Code produces higher fidelity outputs than alternatives for presentations and internal tools. That comparison is Pendo's own observation. On reuse, Lakhani said employees at the product analytics company are building web pages and dashboards that get deployed and shared internally. He was explicit that the work lasts: "These aren't one-off analyses. They stick around."